Translating a medical-device manual is only the start for one documentation vendor: chapters are drafted, then compared for terminology, then merged. A developer there maintains a job queue and a status table to move agents through those stages.

Dynamic workflows in Claude Managed Agents (beta, header `managed-agents-2026-04-01`) can replace that machinery. The session's agent writes a workflow, meaning a program that runs many agents in phases and combines their results. The server executes it in the background as a single workflow run. The workflow either defines its agents itself or picks them from a list that the developer supplies.

To track progress, the developer follows the run by its phases and can read each of its threads. Workflows are on by default with `{"multiagent": {"type": "multiagent_20261001"}}`, a type that Amazon Bedrock doesn't accept. Every agent in a run uses tokens, so a session budget is advisable.